Segment revenue, trailing and forward valuation metrics, and peer comparisons are stored for three of the four audiences that the S&P Global plugin's tear-sheet skill supports: equity research, investment banking/M&A and corporate development. A tear sheet for sales or business development is the exception and uses none of these files. Segment revenue is kept in `segments.csv` (`period,segment_name,revenue,source`), the valuation figures in `valuation.csv` (`metric,trailing,forward,source`) and the peer data in `peer-comps.csv` (`ticker,metric,value,source`), each under `/tmp/tear-sheet/`.